**Tilting hybrid results toward meaning or keywords**

Semantic matches and keyword matches count equally, at weight 1 each, in the hybrid search that the Claude Cookbook's MongoDB Atlas recipe builds for Claude Managed Agents. That search is a `$rankFusion` stage, available from MongoDB 8.0, fusing a `$vectorSearch` pipeline named "vector" with a `$search` pipeline named "lexical". If an agent's tool should favor one kind of match, assign a weight to each pipeline by name. The key for this is `combination`, with `weights` inside it, shown here in Python with `w` as a placeholder for each value:

```python
"combination": {"weights": {"vector": w, "lexical": w}}
```